A team's Claude-based help desk bot is scored three ways: whether it solved the ticket, how a judge model rated the reply, and how wordy it was. For the third number, smaller is the win, and the team wants the report to treat it that way.

The `/claude-api hillclimb` workflow, a loop of running an eval and changing the app, lets them declare this in the `metrics` list of `_state.json`. Each entry has an `id` and a `kind` such as `binary`, `judge` or `float`, and may add a `label` or `"better": "lower"`.

```json
{ "metrics": [
    {"id": "pass",      "kind": "binary", "label": "Pass"},
    {"id": "quality",   "kind": "judge"},
    {"id": "verbosity", "kind": "float",  "better": "lower"}
] }
```

The list is optional. When `_state.json` omits `metrics`, they are inferred from the union of grade keys in `results.jsonl`, the per-case results file. Declaring them overrides that inference. The first `binary` metric, or else `metrics[0]`, becomes the report's headline.